A Ruby service that pulls contact details out of emails with Claude can use structured outputs, which make the reply match a JSON schema. It may hand that schema over as a plain hash:

```ruby
response = client.messages.create(
  model: Anthropic::Model::CLAUDE_OPUS_5_6,
  max_tokens: 1024,
  messages: [{ role: "user", content: "Extract the name: John Smith (john@example.com)" }],
  output_config: {
    format: {
      type: "json_schema",
      schema: {
        type: "object",
        properties: { name: { type: "string" } },
        required: ["name"],
        additionalProperties: false
      }
    }
  }
)
```

Plain JSON is not the only support that the language has. Ruby is one of three languages, alongside PHP and Java, whose Claude SDKs each carry helper options for this stable feature. Those options fall under the heading structured outputs SDK helpers.